**While my code is executing a custom tool, should my event loop pause until the tool returns?**

Keep it reading. In a Claude Managed Agents (beta) session with async tools, the agent can do other work while a call is in progress, so events can continue to arrive during that time. The sequence for a custom tool goes like this. An `agent.custom_tool_use` event shows up on the stream. Provided the call is allowed, you start the tool right then. Your loop goes on consuming the stream while the tool runs. Once the tool completes, you send a `user.custom_tool_result` event with the outcome. A call whose `evaluated_permission` is `ask` needs your review and a `user.tool_confirmation` event first.